An upgrade ticket has sat in the backlog at a car-rental company for months, so the MCP tunnel connecting Claude Enterprise to its fleet-availability server still runs a release earlier than 3.0.0. A developer now wants to tidy up certificates and needs to tell which certificate authority (CA) the install depends on.

On releases before 3.0.0, the way to get the CA fingerprint is to ask your Anthropic account team for it. Until they have given it to you, revoke no certificate. The fingerprint is what shows which CA belongs to the install, and revoking a CA that an install still uses makes its requests fail immediately, until an Owner adds the CA again or you replace it.

So the developer contacts the account team, leaves every certificate in place, and only afterward asks an Owner or Primary Owner for a revocation.